# What Claude draws on inside a classic project

A classic Claude project carries several kinds of information, and Claude does not see all of them.

The name and description that you enter after clicking "+ New Project" are not among the things Claude can read. Anything Claude needs must reach it another way.

The first such way is the project knowledge base, found on the right side of the project's main page. Its "+" button accepts documents, text files and code snippets, which Claude processes and then uses as context in every chat in that project. This matters because chats in one project do not share context with each other unless the information has been added to the knowledge base. On paid plans, a knowledge base that nears the context window limit causes Claude to enable RAG mode automatically, which expands the project's capacity.

Project instructions are the second way. They describe how Claude should behave and respond, and they apply to all of the project's chats. You write them after clicking "Set project instructions" and keep them with "Save instructions."

Memory is the third. Each project has a memory of its own, which Claude combines with your memory from chats outside projects while you work there. Memory from other projects is not used. New memory is saved to the project, and when memory is turned on, Claude can also reference it in chats outside projects. Turning off "Use account memory," under Memory on the project's page, keeps the project's memory separate.